**Did Lindy grow after it adopted Claude, and which model was involved?**

Yes. Anthropic's case study on Lindy, the platform for building AI agents that automate repetitive work, reports that Lindy achieved 10x customer growth after implementing Claude Sonnet 3.5 as the default model for its agents. The tenfold figure measures growth in customers, and the period it covers begins with the move to Claude Sonnet 3.5 as the default. A default model here means the one Lindy's agents run on unless a customer picks a different LLM.